**Q: Claude Code mod: how do I show an agent's transcript in the main view, then return?**

A: Use `$.ui.view`, which Claude Code 2.1.300 added for mods. Passing an object with an `agentId` shows that agent's transcript in the main view when the user asks for it. Passing an empty object goes back.

```js
$.ui.view({ agentId })  // show the agent's transcript
$.ui.view({})           // go back
```

One function covers both directions, and the argument decides which happens: an `agentId` opens the transcript, and `{}` with nothing in it leaves that view.